After leaving a task to run unattended in Claude Code, you need to learn what happened and where to find the result. That result might be at a path, on a branch, in a pull request, or it might simply be an answer. Claude supplies both pieces of information at the end of a background session's job, regardless of the kind of task, in a closing report.